Owen manages operations at a logistics firm. He would like an assistant that updates the team's task tracker instead of just suggesting edits, but he remembers a week lost to figuring out who had altered a shared schedule. He wants any change to be traceable.

Claude Tag, offered on Team and Enterprise accounts, covers both needs. Added to a channel in a team workspace like Slack, it can quickly answer questions, compile information from multiple sources, flag issues, and draft entire documents. It can also make updates and changes right in the team's tools. For that work it uses its own accounts, and it logs every change together with who asked for it. When one of Owen's dispatchers tags Claude in the channel and asks for an update, the log records both the change and that dispatcher as the requester.